`axt-verify version` prints which release of Anthropic's verifier for the Access Transparency log (beta) you are running. If that release does not rebuild the newest leaf version (the log's entry format), install the newest one the way you installed before:

```bash
axt-verify version
go install github.com/anthropics/axt-verify/cmd/axt-verify@latest
```

Leave the `--org` value, the `--state` file and the schedule unchanged. Until your log starts writing the new version, the newer release verifies it as before, since it rebuilds the earlier leaf versions too.